**I'm new to this and I think I botched the setup of our MCP tunnel in Claude Enterprise. I may also have left a certificate authority behind that nothing uses. Is there a supported way to clean up?**

Yes. Two setup repairs match your situation: running setup again, and revoking a CA (certificate authority) that is unused. Anthropic's "Setup repairs" reference for MCP tunnels in Claude Enterprise covers both.

Before a rerun, check your network. The `setup` component needs outbound TCP 443 to `api.anthropic.com` on each run with a setup token. If your organization has a Claude IP allowlist, Anthropic checks the egress address when setup runs, and setup fails with 403 when that address is missing. An Owner or Primary Owner adds it.